An attorney who used to practice elsewhere in Illinois has begun supervising a Chicago family law clinic, and he assumes that knowing the statewide rules is enough to check his students' due dates. The Claude for Law School Clinics plugin cautions against that. Its Illinois bands file, `legal-clinic/references/plausibility-bands/IL.md`, which holds typical deadline ranges, ends its computation-of-time reminder with an instruction about local rules: "Always confirm." The example it gives is the Circuit Court of Cook County, which has its own General Orders and local rules, separate from the statewide Illinois Supreme Court Rules. For a Cook County matter, he and his students therefore confirm a deadline against that court's General Orders and local rules as well. In another circuit court, they check the local rules of the court handling the matter.